When Claude needs the full documentation of the MCP Python SDK while building an MCP (Model Context Protocol) server, the place to get it is `https://raw.githubusercontent.com/modelcontextprotocol/python-sdk/main/README.md`. The method specified for loading that URL is WebFetch. This instruction appears in the Python MCP Server Implementation Guide, which Anthropic includes in its mcp-builder skill in the anthropics/skills GitHub repository.